**Q: So I hooked up an MCP server that some other developer wrote to Claude.ai, and I'm pretty sure the server itself has a security problem. My guess is that I should tell whoever maintains it, and that the anthropics/claude-ai-mcp repo's policy doesn't cover it. Is that correct?**

That's correct. Under the security policy (SECURITY.md) of the anthropics/claude-ai-mcp GitHub repository, issues with third-party MCP (Model Context Protocol) servers are out of scope, and the policy says to report them to the server maintainer. A vulnerability in Claude.ai's own MCP Connector is a different case: the policy lists that as something to report, through Anthropic's responsible disclosure program at https://www.anthropic.com/responsible-disclosure.